Before letting non-admin team leads run reports on Claude usage for their groups, an organization has two prerequisites to check at the organization level. First, its plan must be Claude Enterprise. Second, the reporting feature has to be enabled: open Organization settings, go to Capabilities, then Analytics, and confirm that "Smart reports" is switched on.